**I'm a little nervous about connecting Pushwoosh ManyMoney. Couldn't one badly worded prompt blast a live message to my entire audience?**

According to the plugin's listing in the Claude marketplace, Pushwoosh ManyMoney does not offer that action. The wording is: "To prevent accidental broadcasts, sending live messages is intentionally not exposed." You can use the plugin to draft presets and build Customer Journeys in your Pushwoosh project, but live sending was left out on purpose. The listing describes a second boundary as well, stating that "Every action runs under your own Pushwoosh permissions." Whatever the AI client does through the plugin is therefore done under the permissions you hold in Pushwoosh.